**Trying another approach or compressing context in Claude Code**

Two different needs call for two different tools in Claude Code. If you want to explore an alternative and leave the original session exactly as it stands, branch off with `/branch` or run `claude --continue --fork-session`. If you want to carry on in the current session with part of its context compressed, much as a targeted `/compact` would do, open `/rewind` and choose one of the Summarize options.